**Our model swap came in a hair under the current config's cost on the Claude API. Any saving is a win, surely?**

A small saving counts only if it clears the margin you set in advance. The cost-margin adoption gate of an eval-driven cost-reduction search requires the candidate to be strictly cheaper than the incumbent (your current configuration) beyond a pre-registered margin. The measurement must also use the stated pricing basis: which price sheet applies, whether costs are cache-adjusted, and whether rates are promo or standard. The basis matters because one run's reported cost can diverge severalfold across bases. If your swap's saving falls inside the registered margin, it fails this gate and is not adopted, whatever its quality score. Register the margin before round 1.